**Q: Does Replit's leadership think the choice of model really matters for people who can't code?**

A: Michele Catasta, Replit's President & Head of AI, says that it does. On Anthropic's Problem Solvers page, which features conversations with leaders building on Claude, he states: "To remove the barrier of entry to coding, the model makes the difference. Anthropic continues to have the best coding models on the market." The ranking is Catasta's own assessment, and he does not single out a particular Claude model version. Replit, which lets anyone build an idea in natural language, picked Claude in early 2024 because of its coding capabilities.